Two statuses describe how threshold compaction's data is treated: it qualifies for zero data retention (with restrictions for Covered Models), and it does not qualify for HIPAA. Each status attaches to one listed endpoint. A developer using this Claude beta, which condenses earlier conversation into a summary when input tokens hit a trigger, finds it in the Messages API call that carries context settings, that is, `/v1/messages` with `context_management`.